How often a message comes up in conversations, and how well it performs, are reported by Tribe AI's Brand Voice plugin for Claude Cowork only when data supports them. The frequency percentage depends on having transcript data, and the High/Medium/Low effectiveness rating depends on having outcome data. Three fields carry no such condition: the core idea, when to use the message, and a quoted example of its phrasing. The plugin's guideline template applies this format to every entry under Key Message Pillars.